**Questions and Answers: Safety, Security and Governance in Life Science Testimonials About Claude**

Four companies quoted on Anthropic's Claude for Life Science Teams page raise questions of trust. The answers below report their views.

**Which company set conditions for AI in clinical development?**
Evinova did. It said its partnership with Anthropic works because the two are aligned on one point: "AI in clinical development must be safe, explainable, and accountable." The condition accompanies a prediction. Evinova expects the clinical trial of 2030 to be designed by AI and managed by intelligent agents, with continuous optimization that is beyond human bandwidth at scale.

**Who mentioned interpretability?**
AstraZeneca said that Claude's commitment to mechanistic interpretability provides "a safe, secure, and steerable model" to empower its science-first approach. The company made that point while describing how AI is reshaping its R&D end-to-end and yielding deeper biological insights, among them novel approaches for patient selection.

**Did any company speak about governance?**
Benchling praised Anthropic for putting access, governance and interoperability first while bringing together the best technologies. Its underlying argument was that AI in R&D works only through an ecosystem. Benchling added that scientists have trusted it for more than a decade as the source of truth for experimental data.

**Where does security appear?**
BMS listed security together with agentic capabilities and pace of innovation as the things Claude gives it to unlock decades of siloed knowledge for every employee. In the same statement, BMS called AI the single most powerful opportunity it has to accelerate its mission for patients.